**Q: Does the Compliance API say what a directory resync was aimed at, or only that one ran?**

It can say both. The `org_directory_resync_started` activity in the feed at GET `/v1/compliance/activities` has an optional `sync_destinations` field, an array of strings that lists the sync destinations the resync targets, for example accounts and rbac. Those two are examples, so treat the entries as free strings and expect that the field may be missing. The `org_directory_resync_completed` and `org_directory_resync_failed` activities do not list `sync_destinations`. If you are starting from one of those, use its `resync_uuid`, the identifier of the run, to find the matching started entry and read the destinations there.